**Where outbound campaign endpoints live in Zoom Contact Center**

Twenty-one operations in the Zoom Contact Center API share the prefix `/contact_center/outbound_campaign/`. Six of them work on outbound campaigns under `campaigns`, twelve work on campaign contact lists and their contacts under `contact_lists`, and three work on DNC list phone numbers under `dnc_lists`. The endpoint inventory in the partner-built Zoom plugin's rest-api skill, kept in anthropics/knowledge-work-plugins, files all of them under one tag named Campaigns.